**What fields belong in a catalog of Agent Skills? I'm designing the spreadsheet today.**

An enterprise running Agent Skills for Claude should keep an internal registry with one entry per Skill, and five fields cover it. Purpose states the workflow that the Skill supports. Owner names the team or individual responsible for maintenance. Version is the one currently deployed. Dependencies lists the MCP servers, packages or external services that the Skill requires. Evaluation status holds the date of the last evaluation and its results.

Pair the registry with consistent naming conventions applied across the whole organization. A row for `updating-crm-records`, for example, would name the workflow it supports, who maintains it, which version is live, what it depends on and when it was last evaluated.